Checking the status of the Discord channel, saving a bot token and removing that token are all handled by one skill in Claude Code's Discord plugin, which chooses among them by its argument:

```
/discord:configure
/discord:configure <token>
/discord:configure clear
```

The first form gives status and guidance, the second stores the token, and the third deletes it. The allowed tools for this work are Read, Write, `Bash(ls *)` and `Bash(mkdir *)`, as listed by the `configure` skill itself.